Rewriting a prompt, blocking or retrying a tool call, redacting secrets from tool output, and adding buttons and panes to the terminal or the desktop app are all things a user can do in Claude Code with a mod. Anthropic describes mods as small TypeScript functions that run before, after, or instead of what Claude Code does.